**Giving Claude an instruction for a single turn**

Some instructions in a long conversation matter for just one turn. On the Claude API, a system message can be limited that way: it renders during the current turn, and from then on it remains in history without costing tokens. The developer gets this behavior by giving the system message's `clear_at` field the value `next_user_message`:

```
clear_at: next_user_message
```

Anthropic's Claude changelog of September 1, 2026 introduced this beta under the name turn-scoped system messages.